Tools that fetched from GitHub began failing in developers' local sessions at a manufacturer whose firewall blocked direct GitHub traffic. The network administrator's proxy logs showed the requests never arriving.

The company had a third-party deployment of Claude Desktop with a PAC (proxy auto-configuration) script, which answers for each host with either a proxy or `DIRECT`. Claude Desktop v6.28899.2 (2026-11-19) changed `egressProxyPacUrl` and system PAC files in local Code sessions, except on the Claude API. Where the script answered `DIRECT` for a GitHub host, tools could now skip the proxy, and they failed if the firewall blocked GitHub.

The fix was in the script. To keep a host on the proxy, the administrator had the script return the company's proxy for that host in place of `DIRECT`.